If a connector you installed from the Claude Connectors Directory suddenly stops showing under its directory name, a provider's endpoint change can be the reason. Once the provider points its listing at a new URL, your earlier connector, still on the old endpoint, differs from the updated entry. Because of that mismatch, Claude presents it as a custom connector rather than a named directory connector. Your authentication with the service stays intact.